A wealth manager thinks one fund in a widower's account costs too much, but swapping it could change the account's risk. The client also wants steady income without big swings, so a ready-made allocation might suit him better.

The BlackRock Advisor Center connector for Claude addresses both options. Its marketplace listing says advisors can compare investment alternatives and evaluate potential changes, browse model portfolios, and construct proposed allocations.

For the swap, the listing suggests "Show me the impact on risk and cost if I replace this fund." For the ready-made route, it suggests "Find a model portfolio for a moderate-risk income client," and the manager can follow with "Compare this client portfolio against this model portfolio." The work is advisor driven, and the connector does not provide investment advice, recommend trades, or place them.